Rosa Delgado runs IT for a regional freight company. Management wants its aging internal systems moved to AWS, and she would like a guided process that takes the work in stages instead of one large leap.

The Claude plugin marketplace lists a plugin for this job: AWS Transform, at claude.com/marketplace/plugins/aws-transform. Its stated purpose is to migrate, modernize, and upgrade codebases to AWS, and it does so through guided, multi-phase workflows.

For Rosa, the steps are to install AWS Transform from its marketplace listing and then ask Claude to perform a migration or analysis task. If the freight company's dispatch application runs on .NET Framework, for instance, the prompt "migrate .NET Framework to .NET 8" starts a guided .NET modernization.